Okta is an example of an identity provider that requires the redirect port to match exactly, while Entra ID accepts any loopback port. Claude Desktop on 3P uses a free port for each Vertex Workforce Identity sign-in by default, which suits Entra ID. For an exact-match provider, register `http://127.0.0.1:<port>/callback` (or `http://localhost:<port>/callback` when `redirectHost` is `localhost`) and put the same port number in the integer `redirectPort` inside `inferenceVertexWorkforceOidc`.